What a server signs for a Zoom Meeting SDK join has to agree with what the frontend sends when it asks to join. Comparing the signature payload against the join request is one of the signature checks in the Meeting SDK preflight runbook of the partner-built Zoom plugin, found in Anthropic's knowledge-work-plugins repository. The comparison covers two fields by name, `meetingNumber` and `role`, and each must be the same on both sides.